An HR partner at a software company is rewriting job descriptions for engineers and wonders whether routine programming should be described as something simply handed off to a machine.

Anthropic's 2026 Agentic Coding Trends Report advises a more careful picture. It says that more routine coding tasks can be delegated to AI, but that humans are still reviewing the code. In the report's words the work is not "fully delegated" but highly collaborative. The report argues that this distinction matters in two places: how organizations approach AI adoption, and how they think about the evolving role of engineers. A description consistent with the report would say that engineers delegate routine tasks to AI and review the resulting code, and would avoid language suggesting that those tasks leave human hands entirely.